**A colleague says interleaved thinking works identically in the Messages API and Managed Agents. Correct?**

Both products support it, and in both it comes as part of adaptive thinking, but usage differs. Interleaved thinking is Claude's reasoning between tool calls, after a result returns and before the next call or the answer.

- **Messages API:** it is on by default.
- **Managed Agents:** it is always on, and Managed Agents is the one that sets adaptive thinking.

The distinction is between a default in one product and a fixed behavior in the other. Two supported models fall outside the adaptive route: Claude Opus 4.5 and Claude Haiku 4.5 interleave only with extended thinking, which is deprecated, plus the beta.